Following setup notes from a former colleague, Tomasz is looking for an extra value that is supposedly used when his encryption key gets validated. His organization is on Claude Platform on AWS, and he cannot find one.

The documentation for the `anthropic_workspace` data source in the Anthropic Terraform provider explains why. The required configuration for a customer-managed encryption key (CMEK), given in the CMEK integration guide, includes a separate value used during key validation, unless the organization is on Claude Platform on AWS. On that platform no separate validation value exists. The organization's own key is validated against the Workspace's own `compartment_id`, the identifier of its encryption compartment, when the key is attached.

Order matters for Tomasz. If his key policy uses the compartment condition, he must add the Workspace's `compartment_id` to it before attaching the key.